Visitors to a public help desk can attach screenshots by pasting links, and the application passes those links to an agent as images. The developer has left web tools off on a self-hosted Claude Managed Agents server and assumes that no outside site can be contacted.

That assumption is wrong for images and documents sent by URL. The server's web settings and MCP settings do not apply to them. The Claude API can load such a URL from any site, even while web tools are off, and the URL can carry data to the site that it names.

The help desk should therefore inspect the URLs in messages from untrusted sources before it sends those messages to a session. The check belongs in the application code, ahead of the session.